Getting a complete slide deck back sooner is the stated benefit of a change Anthropic listed in its Claude changelog. The shorter wait comes from producing several slides at the same time while a presentation is being made. The product that gained this behavior is Claude for PowerPoint, which is Claude working in PowerPoint.